While iterating in the simulator, a Swift developer using the Claude for Foundation Models package (beta, for iOS 27, macOS 27, visionOS 27 and watchOS 27) can authenticate with a plain API key. That key must stay out of the released app, because a bundled key can be extracted from a shipping build. For release, the app can prove itself through App Attest, which is the recommended route, or send requests through the developer's own backend. These three choices are `.apiKey("...")`, `.appAttest(clientID: "clid_...")` and `.proxied(headers:)`, and each is passed to `ClaudeLanguageModel` as its `auth:` argument:

```swift
// Simulator iteration only; don't ship a bundled key.
let model = ClaudeLanguageModel(name: .sonnet5, auth: .apiKey("..."))
```